The Free plan does not include Claude for Outlook, which is generally available on Pro, Max, Team, and Enterprise plans. A person with a Free Claude account can install the add-in but cannot finish signing in. After they select "Connect" on the page that opens in the browser, that page says which plans include the add-in and links to the upgrade page. The Claude pane in Outlook keeps showing the sign-in code until it expires.